**Getting from a team wiki into a coding session on a phone**

Priya runs an on-call rotation. Her wiki tells engineers to "open Claude on your phone, find the coding part, and start something new," and she wants a single tappable link in place of those steps.

The Claude mobile apps for iOS and Android respond to the `claude://` URL scheme, a link prefix that opens the app. A web page like her wiki can use these links, and so can third-party apps and shortcuts. They can open the Code tab, jump to an existing Claude Code session, or prefill the new-session composer, where a session's first request is typed.

```
claude://code/new
```

Priya should check one condition before publishing: these links require Claude Code access on the account. They won't work for an engineer who lacks it.